Core Maintainers of the Model Context Protocol (MCP) project are responsible for protocol evolution and project direction under SEP-932, the Specification Enhancement Proposal on governance created on 2025-07-08. The role requires a deep understanding of the MCP specification. Core Maintainers meet bi-weekly for decisions, and a majority vote among them can veto a decision made by Maintainers, the people responsible for specific components such as SDKs. SEP-932 records the design as accepted and omits later changes.